**Keeping the original memory store untouched when dreaming**

Nothing extra is needed to protect the input memory store when you start a dream, the asynchronous Claude API job (beta) that reorganizes a store using past sessions. By default the result lands in a fresh store, which begins as a copy of the input and belongs to the dream's workspace, while the original stays as it was. This behavior is named `create_new`, and it applies whenever a `POST /v1/dreams` request omits `output_behavior`. It can also be stated explicitly:

```json
"output_behavior": {"type": "create_new"}
```